A friend at another company says that deleting the sign-off cured her save error, and an engineer at a piano-lesson scheduler considers copying the trick.

Results differ on the Security posture page in claude.ai, depending on which message blocked the attestation. If the friend's organization could not see the comment, clearing did end her refusal, and the price was the hidden comment, gone permanently, plus the attestation if it was still in effect.

The engineer's message is the other one: "This attestation may have a comment that couldn't be loaded." For him, clearing might change nothing about the message, which can stay on every attestation, while any comment on the one he cleared is deleted beyond recovery. He should reload and try again, then contact his Anthropic account team if the message remains.